**Session mechanics for agents over MCP: Agents Interest Group or somebody else?**

Somebody else. In the Model Context Protocol (MCP) community, transport wire formats and session mechanics are owned by the Transports Working Group (Transports WG), and both are out of scope for the Agents Interest Group. The two groups are still connected. The Agents Interest Group's charter lists the Transports WG as a related group because task polling, multi-round-trip requests, stateless operation, and request association depend on transport and message-flow semantics. When an agent use case under evaluation raises a transport question, the Agents Interest Group coordinates with the relevant group.